# Design note: streaming Claude through an SDK versus raw HTTP

**Context.** A Python chat service needs to display Claude Messages API output incrementally. The API streams over server-sent events (SSE), which the service can consume through the Anthropic Python SDK or parse directly.

**Option A: direct integration.** The service would handle the events itself, in this order:

1. `message_start`
2. Potentially multiple content blocks, each with `content_block_start`, potentially multiple `content_block_delta` events, and `content_block_stop`
3. One or more `message_delta` events
4. `message_stop`

It would also watch for failures delivered as events, which the API might occasionally send. During high usage, for instance, the stream may contain `event: error` with this data:

```json
{"type": "error", "error": {"type": "overloaded_error", "message": "Overloaded"}}
```

Without streaming, the same condition would normally be an HTTP 529.

**Option B: the SDK.** Displaying text takes a context manager and a loop over `text_stream`:

```python
client = anthropic.Anthropic()

with client.messages.stream(
    model="claude-opus-5-6",
    messages=[{"role": "user", "content": "Hello"}],
    max_tokens=256,
) as stream:
    for text in stream.text_stream:
        print(text, end="", flush=True)
```

Failures take a different route here. The `error` event never reaches application code. The SDK terminates the stream, and whichever code is reading it gets an error in place of the event.

**Decision.** The service uses Option B, in line with Anthropic's recommendation to use the client SDKs in streaming mode.

**Consequences.** Error handling goes around the code that reads the stream, which in this example is the `for` loop. A branch that checks for an event of type `error` would never run under the SDK, so the service does not include one.